Automating tasks on a macOS system from Claude can be done by running AppleScript commands, and those commands are executed through `osascript`. The Claude marketplace plugin that provides this capability is called Control your Mac. Its listing is found at claude.com/marketplace/plugins/control-your-mac, where it is described as a tool for executing AppleScript in order to automate work on macOS.